A research librarian set up two literature lookups for her institute's scientists. One was added from the online directory and the other was custom-built to run on each desktop. She is writing a help page and had planned to describe both with the same sentence.

They take different routes in the Claude Science desktop app. A connector links Claude to an outside service. Calls to connectors that Anthropic hosts, from the claude.ai connector directory, pass through Anthropic's connector service, just as they do in claude.ai. Local connectors, whether Featured or custom, call their external services directly without passing through Anthropic. In both cases connector results become part of the conversation that is sent in requests to Claude. Her page should add that the standalone app closed on December 16, 2026 (January 8, 2027 for Enterprise).